Lucía, a data engineer, keeps her Claude Code sessions at a low effort level for quick edits, but she wants more effort spent whenever her schema-migration skill runs. Adjusting the session setting each time is easy to forget.

She can put `effort` in the skill's `SKILL.md` frontmatter. It sets the effort level for the rest of the current turn and overrides the session effort level. The options are `low`, `medium`, `high`, `xhigh` and `max`, and which of them are available depends on the model.

```yaml
---
name: plan-migration
description: Plan a database schema migration
effort: high
---
```

The field does not override the `CLAUDE_CODE_EFFORT_LEVEL` environment variable, so Lucía should check for that variable if nothing changes. With `context: fork`, which runs the skill in a forked subagent, the value sets that subagent's effort level instead.